# Memo: Setting Up Our Design System in Claude

**To:** Design and marketing teams
**Subject:** Getting Claude's output on brand

**Proposal.** We should create a design system in Claude and share it across the organization. The feature is in beta and is available on our Team plan.

**What it is.** A design system captures our design decisions a single time, in a form that colleagues and software can both reuse. Inside Claude it works as an introduction to our brand. Once it is set up and shared, what we make with Claude can start from our own colors, type and components.

**What each group gets.** Claude draws on the design system for three kinds of work: decks, designs and prototypes.

- Marketing mostly makes decks. Our colors, type styles and fonts apply to those.
- Product makes designs and prototypes. The same colors, type styles and fonts apply, and these two can also use our real components. That only works if we include the components in the design system.

**Who does what.**

1. One designer creates the design system and tries it. Any person with access can do this.
2. The designer shares it with a few named reviewers, which also needs no special role.
3. An owner of our organization shares it with everyone and makes it the default. Both actions take an owner, so we should line one up before the review ends.